**Blank output twice during an MCP tunnel token switch**

Empty output is allowed once. On Docker Compose, a Claude Enterprise MCP tunnel changes connect tokens by starting a second tunnel client that reads the new token, then running a command that stops the old client if the new one logged `relay authenticated`. If that command prints nothing, repeat it. Silence on both runs counts as a failed switch, and so does the message `at capacity`. Either result sends you to the recovery step **Remove the second tunnel client**, which you carry out in the shell where you ran the switch.